Zoom webhook signature verification, as the Zoom plugin's example in Anthropic's knowledge-work-plugins repository implements it, rebuilds the signature and compares it. The server forms the message `v0:{timestamp}:{body}`, hashes it with HMAC-SHA256 using the webhook secret as a hex digest, prepends `v0=`, and checks the result against the `x-zm-signature` header. Here `signature` holds that header and `timestamp` holds `x-zm-request-timestamp`:

```javascript
const message = `v0:${timestamp}:${JSON.stringify(req.body)}`;

const hashForVerify = crypto
  .createHmac('sha256', WEBHOOK_SECRET_TOKEN)
  .update(message)
  .digest('hex');

const computedSignature = `v0=${hashForVerify}`;

return signature === computedSignature;
```